A hobbyist runs a long text adventure with Claude as narrator. Every turn her script resends the whole story so far, and she would rather send only the player's newest move.

A Thread in the Claude API's beta Messages API does this. A Thread is conversation state held by the server, set through `BetaMessageThreadParam`. On the first request she uses the create form:

```json
{"type": "create"}
```

This asks the server to hold the conversation's state under the `id` of the response. She saves that `id`. On a later turn she uses the continue form:

```
{"type": "continue", "previous_message_id": ...}
```

Continuing resumes from a previous response, named in `previous_message_id`, so that only the new turn's messages are sent. Her request carries the latest move rather than the full history, and the response keeps its usual shape.